An escape-room company wants its puzzle guides stored on Claude Platform. The Java developer has begun assembling an HTTP upload by hand and suspects that the Anthropic Java SDK already has something shorter.

It does, in three steps. First, wrap the content in a `MultipartField`, the class through which the SDK accepts files. Second, hand that field to `FileUploadParams`. Third, call `client.files().upload(params)`, which returns a `FileMetadata`.

```java
import com.anthropic.core.MultipartField;
import com.anthropic.models.files.FileMetadata;
import com.anthropic.models.files.FileUploadParams;
import java.io.InputStream;
import java.nio.file.Files;
import java.nio.file.Paths;

MultipartField<InputStream> field = MultipartField.<InputStream>builder()
    .value(Files.newInputStream(Paths.get("/path/to/file.pdf")))
    .contentType("application/pdf")
    .build();

FileUploadParams params = FileUploadParams.builder()
    .file(field)
    .build();

FileMetadata fileMetadata = client.files().upload(params);
```

Watch the imports: `MultipartField` lives in `com.anthropic.core`, while the other two classes are in `com.anthropic.models.files`. The same three steps apply when a guide comes from a URL or from bytes in memory.